After importing a zip file into Claude Desktop for Claude for Government, some Code sessions or Cowork tasks may be absent from the sidebar. The likely reason is that they were archived on the old computer and kept that state. Code sessions are found in the **Code** tab: hover over the session list's heading, click **Group and sort**, choose **View all**, and then **Archived**. Cowork tasks use a different control: where the tasks are listed, hovering over **Recents** reveals **Filter and group recents**, where you pick **Status > Archived**.